**When `drop_block` doesn't clear an invalid signature 400**

Setting `thinking.block_binding.prefix_mismatch_behavior` to `"drop_block"` (beta `thinking-binding-controls-2026-08-01`) helps with thinking blocks invalidated by edited conversation history, yet one Claude API signature error persists under every value of that setting. The wording tells the two cases apart. If ``Invalid `signature` in `thinking` block`` is followed by "The block is bound to a different conversation", history changed after the block was produced. If no such sentence appears, the API returns a 400 unconditionally, because that form reports a tampered signature.